The `action` field of a hookify rule decides what happens when the rule triggers in Claude Code. Anthropic's hookify plugin accepts two values. `warn` shows the rule's message but allows the operation, and it is the default when the field is omitted. `block` prevents the operation or stops the session. The rule template in the `/hookify` command file shows the field like this:

```markdown
action: {warn|block}
```